After switching endpoints, a game studio's spending chart came out in a strange order, and quiet weekends vanished from it. The developer's parser expected one entry per day, earliest first.

That was the shape of the legacy Claude Enterprise `usage_report` and `cost_report`. They return time buckets oldest first, empty buckets included. Each bucket holds at most its top 100 groups, and `limit` counts buckets.

The Usage and Cost Analytics API (beta) returns rows instead. There is a row for every combination that has data, and rows are ranked by `order_by`. Each row has its own `starting_at` and `ending_at`, its dimensions sit in `group`, and its metrics sit in `usage` or `cost`. Here `limit` counts rows.

For the chart, the developer requests `time_bucket_width=1d` with `order_by=time&order=asc` and groups rows by `starting_at`. Missing days get zeros, except recent days, whose data might not have arrived.